A Claude API customer seeking features beyond the standard suite was pointed to sales under the arrangement announced on October 8, 2024. The standard feature suite itself had formerly been referred to as Build. This structure took the place of two plans that Anthropic deprecated on that date, the Build plan and the Scale plan.